**Why "continue" should wait sixty seconds**

Prompting an agent right after one of its threads halts on a rate-limit message is premature in Claude Managed Agents (beta), where the advice is to let a minute pass first. The halt shows up as a `session.error` on that thread's stream. Where async tools are in use, an affected tool call gets a server retry instead. The cause is the server's limit on how much an organization's sessions do in total each minute.